**The `canceling` state of a Message Batch**

`canceling` is the state that a Message Batch, a batch of requests in the Claude API's Message Batches API, enters once its cancellation has been initiated through the beta endpoint `POST /v1/messages/batches/{message_batch_id}/cancel`. While the batch is in this state, the system may complete any requests that are both in progress and non-interruptible. It finalizes the cancellation after that, so `canceling` marks a cancellation that has begun but is not yet finalized.